A plugin published in the Claude directory is listed once for claude.ai, the Claude desktop and mobile apps, and Cowork, but that shared listing does not mean every part of the plugin works everywhere. Which of the plugin's components load is decided per surface, a surface being one of those apps or sites. A developer who wants to know what loads where can check Anthropic's guide "Plugin feature support across platforms", which lists component support for each one.